**Light at the start, full when needed: deferred loading in Claude Code**

Two Claude Code extensions put only a small part of themselves into context when a session begins and hold the rest back. With the first, Claude initially gets tool names, and the complete schemas arrive on demand, so little context is spent before a tool is called; these are MCP servers. With the second, by default each item's description is present in every request at low cost, and the whole body comes in upon use; these are skills.